An existing Anthropic commitment can go toward Claude usage in Linear, the product development system, and pay as you go is the alternative. Not every credit qualifies, since some can't be used, and whatever subscription Linear charges is billed separately from the Claude usage. These terms belong to linked billing, a beta feature that Linear supports for Claude Platform organizations billed directly by Anthropic.